"Can I mark this done?" writes a developer at a parking-reservation app, who has moved every listed Claude API call out of an agent's sandbox. A reviewer notices that a former vendor's key is still sitting in an agent prompt.

Two steps remain in this Claude Managed Agents (beta) migration for `limited` cloud sandboxes. First, the developer removes each API key that another organization owns from every place checked at the start: files, repositories, agent prompts, deployments and vault credentials. Second, the developer repeats the original search, with the same terms such as `ANTHROPIC_API_KEY` and `sk-ant-`. The work is complete when no sandbox code makes a call from the list and no other organization's API key remains. Keys from the session's organization (the one running the session) and from trusted organizations stay for now, and removing them is a separate job.